**Leftover objects and repeat failures after an MCP tunnel's Argo CD sync**

Two things can get in the way after an Argo CD sync of a Claude Enterprise MCP tunnel fails at setup and you clear what it left. The next sync may fail right away with the same message as the first one; the response is to sync once more. Before that, an object from the failed sync may refuse to go away when you delete it. Open it with a tool such as `kubectl edit` and remove its finalizer, `argocd.argoproj.io/hook-finalizer`.